**Q: Building a dashboard for Claude Managed Agents. Which event tells me what a new workflow run is called and what stages it has?**

Listen for `workflow_run.created` on the session's event stream. As a workflow run starts in Claude Managed Agents (beta), that event shows three things about it: the run's name, its description, and its phases, which are the named stages of the run, such as "Read the contracts." A workflow run is the execution of a program that the agent wrote to run many agents. Runs have no approval step before they start, so this event is also where you can see what the agent launched and ask it to stop a run you didn't approve.